**No setup run to repeat**

A team deploys its Claude Enterprise MCP tunnel with `kubectl apply` and looks for a way to rerun setup. There is none for that install. The cause is the certificate choice that `kubectl apply` demands, which leaves setup unused whatever tool deployed the install. That choice is the certificate option of using your own server certificate. Teams on a research preview tunnel should note that the repair instructions cover release 3.0.0 and later only.